`SKIP` at the start of a `path` line is not a failure in the output of `doctor`, the Claude Enterprise MCP tunnel client's command for showing how it connects to Anthropic. Those lines begin that way because the `auth` check is the one that tests the connection. Judge the forward proxy check on other grounds: each of the two `relay.anthropic.com` hostnames needs a `path` line that names the forward proxy and an `auth` line that starts with `OK`. Anything short of that means stopping, fixing the cause and running `doctor` again.